More than 35 features of the Zoom Meeting SDK for Windows are said to be reachable in the same way. Audio, video, chat, recording, participants, screen sharing, breakout rooms, webinars, Q&A, polling and whiteboard all start from fetching a controller, continue with implementing an event listener, and end with registering that listener and calling methods. The claim that one pattern covers all 35+ features is made by `zoom-meeting-sdk-windows`, a skill of the Zoom plugin in Anthropic's `knowledge-work-plugins` repository.